Whenever a homeowner changes the project budget, a construction-estimating assistant on Claude Fable 5.2 rebuilds its system prompt from the database, and the model's earlier reasoning stops being usable. The developer wants a rule that covers this case and future ones.

Preserved thinking on the Claude API ties each `thinking` block to the system prompt, tools and messages before it. Every append-only fix follows one principle: the transcript is the source of truth, and whatever the model needs to know later is added at the tail, never written into the head.

Applied here, the prompt is rendered once and its bytes are stored with the conversation. A budget change goes in a newly appended message stating what changed. A mid-conversation `role: "system"` message carries system-prompt authority and invalidates nothing; a plain one needs no beta on Claude Fable 5.2. Conversations already running keep the `system` from their last successful request.